Allowlist or blocklist? For the Claude API bash tool, where your application runs the shell commands that Claude requests, the allowlist is the one to use. An allowlist names what is permitted and refuses the rest, whereas a blocklist misses any command it didn't anticipate. The allowlist check has limits of its own: it works as a tripwire for obvious mistakes and is not an enforcement boundary. Real control comes from running the whole session inside a container or a virtual machine.